Amazon Bedrock and Microsoft Foundry hosted on Azure each offer extended thinking on a single model, Claude Haiku 4.5, through the Messages API. Extended thinking is the legacy setting that gives Claude a token budget for thinking via `budget_tokens`. Here "Amazon Bedrock" means the offering that is separate from Amazon Bedrock (bedrock-runtime), which supports the setting on more models.